Three days after its launch on September 28, 2026, Claude Sonnet 5.5 gained support in a research preview feature on the Claude Platform. Claude Opus 5.5 and Claude Fable 5.1 gained it in the same update, dated October 1, 2026. The feature that took on all three models was Dreams.